**Q: Should the send button be greyed out while a tool is in progress? Our product is a chat app on Claude Managed Agents, and sessions are created with async tools.**

Leave it active. In a session created with `async_tools={"type": "enabled"}`, the agent can keep working and answer messages while tool calls run. A chat client should send each user message immediately with `events.send` (`client.beta.sessions.events.send` in the Python SDK), even while calls are open, and should not hold messages until those calls finish.

Read the user's input outside the loop that consumes the session stream, so that neither one blocks the other. If your app also opens sessions that it didn't create, check `async_tools` on the session response first: without async tools, the agent does nothing else until its tool calls have results.